**Lab session: follow the cache breakpoint through a Python chat**

*Goal.* Use the Anthropic Python SDK and Claude Opus 5.6 to see how automatic prompt caching treats a lengthening conversation. A cache breakpoint marks the end of the prompt prefix that the Claude API stores for reuse. Run the lab on any platform except Amazon Bedrock (`bedrock-runtime`), which lacks automatic caching.

*Step 1.* Send a history that ends at the second user turn. The `cache_control` argument is the only addition, and `system` and each `content` remain ordinary strings.

```python
client = anthropic.Anthropic()

response = client.messages.create(
    model="claude-opus-5-6",
    max_tokens=1024,
    cache_control={"type": "ephemeral"},
    system="You are a helpful assistant that remembers our conversation.",
    messages=[
        {"role": "user", "content": "I am planning a vegetable garden."},
        {"role": "assistant", "content": "Good project. How much space do you have?"},
        {"role": "user", "content": "About ten square meters."},
    ],
)
print(response.usage.model_dump_json())
```

Minimum token thresholds apply to caching, so use longer text than this sample if nothing gets cached.

*Step 2.* Append the reply and a new user message, resend within the 5-minute default lifetime, and repeat once more. Expect this sequence, where User(n) and Asst(n) number the turns:

1. Ending at User(2): nothing is read, and the whole prompt is written.
2. Ending at User(3): System through User(2) comes from cache, while Asst(2) and User(3) are written.
3. Ending at User(4): System through User(3) comes from cache, while Asst(3) and User(4) are written.

*Observation.* You edited no markers between steps. The API puts the breakpoint on the last cacheable block of every request, which is why this mode fits chat histories.

*Caution.* A last block that is ineligible as a breakpoint target triggers no warning. The system silently picks the nearest eligible block before it, and caches nothing for that request when it finds none.